To see what Managed Agents deployments have been doing across a workspace, a developer can send a bare GET to `https://api.anthropic.com/v1/deployment_runs` with only headers attached. Nothing goes in a body, and the URL needs no query string. Without `deployment_id`, the results cover every deployment in the workspace, 20 per page by default. Each result is a deployment run: one scheduled or manual firing of a deployment. This beta operation of the Claude API is named List Deployment Runs.